**Keeping requests running while a history edit gets fixed**

Suppose production requests to Claude Fable 5.2 return 400 errors because code edits the conversation and resends thinking blocks, failing the prefix check. While the fix is underway, the API can discard the affected blocks and proceed without their reasoning. Output tokens can rise as a result, so this is not a long-term setting. To enable it, include `thinking-binding-controls-2026-08-01` in the `anthropic-beta` header and set `thinking.block_binding.prefix_mismatch_behavior` to `"drop_block"`. Where any mismatch signals a bug in your code, production should stay on that parameter's default of `"error"`.